A freelancer named Omar has inherited an old billing application and needs to add a new tax rule. Before anything changes, he wants to know which files are involved and what the approach would be. So far he has been ending each prompt with "please don't touch anything yet."

Claude Code has a permission mode for this, called Plan mode. In Plan mode, Claude explores the project by reading files and running shell commands, but it does not edit source files. It compiles a plan of action before starting any work, giving Omar something to read and adjust first. He should keep in mind that exploring can include running shell commands; what the mode holds back is edits to his source files. Permission modes can be configured in Claude Code's settings file.